**Q: Need a Claude Code subagent that only reads from a database. What does the definition look like?**

Give it Bash and a `PreToolUse` hook, which validates an operation before it executes. With this frontmatter, the script named in `command` runs before each Bash tool call:

```yaml
---
name: db-reader
description: Execute read-only database queries
tools: Bash
hooks:
  PreToolUse:
    - matcher: "Bash"
      hooks:
        - type: command
          command: "./scripts/validate-readonly-query.sh"
---
```

You write `validate-readonly-query.sh` to exit with code 2 when the command contains common SQL write keywords such as `INSERT`, `UPDATE` or `DROP`. That check blocks only commands containing those keywords and lets other writes through, so also connect with a read-only database user. If the agent file is project-level, accept the workspace trust dialog for its folder, or Claude Code skips the hook.